Student pilots at a flight school quiz themselves against one training manual. The developer wants to hand the PDF to Claude a single time and then mention it by a short reference in later calls.

With the Files API in the Python SDK, that takes two steps. First, open the file in `"rb"` mode and upload it. Second, place the returned `id` in a `document` block whose source type is `file`.

```python
client = anthropic.Anthropic()

with open("/path/to/document.pdf", "rb") as f:
    file_upload = client.files.upload(file=("document.pdf", f, "application/pdf"))

message = client.messages.create(
    model="claude-opus-5-6",
    max_tokens=1024,
    messages=[{
        "role": "user",
        "content": [
            {"type": "document", "source": {"type": "file", "file_id": file_upload.id}},
            {"type": "text", "text": "Write five quiz questions about stall recovery."},
        ],
    }],
)
```

This source type is unavailable on Amazon Bedrock and Google-managed Claude Models on Google Cloud, which accept only base64. Microsoft Foundry allows it with a Hosted on Anthropic deployment.